Customer-owned storage is the part of Anthropic's Enterprise Frontier Safeguards (in beta) that lets an organization keep its Sealed Safety Data in storage in its own cloud account. The bucket that holds this data is called a safety data bucket, and the organization's team can't read the Sealed Safety Data inside it. In the Claude Console, the bucket is selected under **Sealed Safety Data storage**. That setting is separate from **Safety Case and Transcript storage**, which selects the Case bucket where Anthropic writes readable Safety Cases and Transcripts.